**Cost of cache breakpoints in Claude prompt caching**

Cache breakpoints, the `cache_control` markers that tell the Claude API where a cached prefix ends, are free. Their number has no effect on pricing. Charges come from three things: content written to the cache, content read from the cache, and regular input tokens for uncached content. Only the amount of content cached and read determines the caching part of the bill.